**The key pasted into a config file was rotated**

Omar, an analyst, pasted an access key into a configuration months ago so Claude Code could reach his team's remote metrics service. The team replaced the key last week, and tool calls now fail:

```text
MCP server "<name>" rejected the Authorization header in its config (update it, then run /mcp to reconnect)
```

The metrics service is a remote MCP server, and Omar's configuration gives it a static `Authorization` header, a fixed value stored with the server's settings. Claude Code shows this message when the server rejects that header on a tool call.

The fix has two steps, in this order. Omar first updates the header value in the place where the server is configured, using the new key. He then runs `/mcp` in Claude Code and reconnects the server.